**How does a Java client go on sending the key the earlier way?**

It sets the header directly and skips the builder's `apiKey` call. That call produces `Authorization: Bearer <key>` in the Anthropic Java SDK for Claude API version `2026-10-21`, which doesn't serve a gateway that looks in `X-Api-Key`. The replacement on `AnthropicOkHttpClient.builder()` is `putHeader`, given the header name and the key:

```java
AnthropicClient client = AnthropicOkHttpClient.builder()
    .putHeader("X-Api-Key", apiKey)
    .build();
```